**My fallback summarizer runs whenever compaction comes back empty. Any catch?**

*On Claude API message threads, if threshold compaction (beta) gives a `compaction` block with `content: null`, I write a summary myself and start a new thread from it. I assumed that's always allowed.*

It's allowed unless an async tool call is still running, which you can tell from the call's latest `tool_result` before the block having `status: "running"`. A thread built from your summary doesn't contain that call, so results arriving later have no call to answer.

Gate the fallback on that check. While a call is running, either send the same request again or send the full conversation without `thread`, since both preserve the call. If `stop_reason` is `"refusal"`, go with the full conversation.